Global Premier partners, the top tier of the Claude Partner Network, were certifying people on Claude in the largest cohorts, according to Anthropic's July 23, 2026 announcement. Accenture committed to 50,000 certified professionals across foundational, technical and specialized tracks. PwC was to certify 30,000. Capgemini, DXC and UST each named 20,000, while Deloitte and KPMG each named 15,000. Cognizant was to certify 10,000 developers and engineers, and Infosys and TCS each committed to 10,000.